**Briefing: what the LOIS connector for Claude can reach and what it can change**

This briefing covers the access boundaries of the LOIS connector for Claude. LOIS is Filevine's legal AI assistant, and the connector lets someone in Claude ask about the documents in one Filevine matter and get a reply based on them, with no visit to the LOIS console.

*Can it modify Filevine?* No. The connector is read only. It has no ability to alter anything in Filevine, so asking a question through it leaves Filevine's contents as they were.

*Whose access does it use?* The signed-in user's. Every action runs as that person. The consequence is that the connector reaches only the matters and documents the user is already able to open in Filevine. A matter that is closed to the user in Filevine stays out of reach through the connector too.

*What must be in place first?* A Filevine account with the LOIS product is required.

The two limits address different questions. Running as the signed-in user determines how far the connector can see: no further than the user's existing Filevine access. Being read only determines what it can do with what it sees: it can supply answers, and it cannot make changes. If a colleague with broader Filevine access signs in, the connector reaches what that colleague can access, and it remains read only in that case as well.